`ccr_agent_proxy_provisioning_link_generated` opens a group of five activity types in the Claude Compliance API feed, returned by GET `/v1/compliance/activities`. It means that an organization owner created a one-time link so that a teammate can submit a credential into a target Claude Code agent proxy profile, which is a named, reusable bundle of access policy, without holding the owner role. The other four types in the group are `ccr_agent_proxy_provisioning_link_submitted`, `ccr_agent_proxy_provisioning_link_enabled`, `ccr_agent_proxy_provisioning_link_revoked` and `ccr_agent_proxy_provisioning_credential_rejected`.